What the Claude Agent SDK hands a developer is a ready-made agent loop together with tool execution, meaning the running of the tools the agent uses. Hosting is not handed off, because the SDK runs in a process that the developer operates. This mix explains its middle position among Claude's build paths. It offloads more than the Messages API, where the loop is written by the developer, and less than Claude Managed Agents, where Anthropic hosts the loop, tool execution, and runtime.